# Decision guide: how should skills reach a Managed Agents agent?

Skills are file-based packages of workflows, context and best practices for agents in Claude Managed Agents. The feature is in beta, with the header `managed-agents-2026-04-01`. Four questions settle how to deliver them.

**Which platform hosts the agent?** Beta support spans the Claude API, Amazon Bedrock, Claude Platform on AWS, and Claude Models on Google Cloud (Anthropic managed). On Amazon Bedrock the answer is folders: agents obtain skills that way, without the Skills API and without a GitHub repository. The next two questions describe routes that Bedrock does not use.

**Do the skills live in a code base?** Skills kept in a GitHub repository can be loaded by mounting that repository on the session. Otherwise, list them in the agent's `skills` array at creation (`Skills` for C# and Go).

**Is the skill pre-built or your own?** Anthropic's document skills can be attached right away. A custom skill has to be created first, and its bundle is sent directly to the Skills API. Uploading through the Files API is not the path for skill bundles.

**How many are really needed?** One session supports as many as 500 skills. The count is taken over all agents in the session with duplicates removed, so a skill shared by three agents uses one slot. Staying under the cap does not make skills free: each takes a modest share of the session's context window, and mounting more of them lengthens sandbox startup. Give each agent just the skills its task calls for.